# Review exercise: true or false on Claude Code's mid-April 2026 releases

Each statement concerns Claude Code 2.1.110 (April 15, 2026) or 2.1.111 (April 16, 2026). The answer follows the statement.

**"Enabling Remote Control was enough for Claude to send push notifications."**
False. The push notification tool in 2.1.110 let Claude send mobile push notifications when Remote Control and the "Push when Claude decides" config were both enabled.

**"Resuming a session brought back every scheduled task."**
False. In 2.1.110, `--resume` and `--continue` restored only unexpired scheduled tasks.

**"`/reload-plugins` could be run from a phone."**
True. Version 2.1.110 made `/reload-plugins`, `/context` and `/exit` work from Remote Control clients, meaning mobile and web.

**"`Ctrl+O` toggled focus view."**
False from 2.1.110. That release left `Ctrl+O` with one job, toggling between the normal and verbose transcript, and it added `/focus` as the separate toggle for focus view.

**"The verbose transcript was the feature added for logging raw API traffic."**
False. For that need, 2.1.111 added an environment variable, `OTEL_LOG_RAW_API_BODIES`. It sent full API request and response bodies out as OpenTelemetry log events for debugging.

**"All of these changes arrived in one version."**
False. Push notifications, task restoration, the Remote Control commands and `/focus` came on April 15, 2026, and the OpenTelemetry variable came a day later. Running `claude --version` shows which version is installed.